Account managers at PayPal gained more time to spend with merchants once report preparation fell to 5–10 minutes, the company's Claude case study reported. They also received merchant growth signals each week, including some that had not been detected before. Both results were attributed to the Claude-based analytics platform AMOS (Account Management Operating System).